**Making a sandbox setting apply across projects**

To have the same Bash sandbox configuration follow you from one project to another in Claude Code, put it in the settings file under your home folder: `~/.claude/settings.json`. Bash sandboxing restricts the write locations and network hosts available to the shell commands Claude runs, and a setting stored at that path is not tied to a single project the way an entry in `.claude/settings.local.json` is.